**`agent_address` for spiffe-helper with Idira SWA: `/run` or `/tmp`? I've seen both.**

Each is right for a different platform. `agent_address` in `helper.conf` names the socket of the Idira Secure Workload Access (SWA) Agent, from which spiffe-helper fetches the token your workload exchanges for Claude API access. On VMs and bare metal, use `/run/swa-agent/api.sock`. On Kubernetes, use `/tmp/swa-agent/public/api.sock`. Kubernetes also needs a mount so the spiffe-helper sidecar can see the socket: add a `hostPath` volume for the directory `/tmp/swa-agent/public` at that same path in the sidecar. Mount the directory and not the `api.sock` file, so the mount keeps working when the SWA Agent restarts.